Complete content blocks in a Resumable Messages turn go back to the Claude API unchanged after a fallback, meaning after another model has taken over from one that refused. Each later request includes every complete block exactly as the application received it, including those from the refused output. Incomplete blocks aren't part of this requirement. In a stream with server-side fallback, a block that closes with `incomplete: true` is left out. Resumable Messages is in beta.